Skills are the part of a Claude plugin that holds the knowledge and workflows shaping how Claude works. A skill might be a few lines about a formatting preference, a detailed methodology that covers a full review framework, or a structured workflow. There are two ways for a skill to come into play. Claude reads each skill's description and draws on the skill when that description matches the current work. The user can also invoke it directly by typing `/` in the prompt and using the slash menu.